Single-width text symbols line up in any terminal font, which is why the forecast band in one Claude Code mod uses characters like ☀ for Clear and ☇ for Storm. The earlier version had emoji icons, and the font of the terminal used for testing didn't include them. The mod that made this change during its build is Token Weather, the context-window forecast in the anthropics/claude-code-playground repository on GitHub.